**I assumed the Claude Agent SDK only gives you the loop, so files, session state and monitoring are entirely on me. Correct?**

No, it goes further than the loop. The Claude Agent SDK provides many elements of production infrastructure through the machinery of Claude Code, Anthropic's agentic coding tool. Your agent gets a real filesystem to work in. Session state is persisted, either locally or on external storage. Observability is exportable through OpenTelemetry into whatever monitoring stack your team already runs. "Many elements" does not mean all of them, though: Anthropic's Applied AI team notes that as teams moved agents out of local development into production, they needed a way to deploy them at scale with managed infrastructure.